**Approval versus activation in Enterprise Frontier Safeguards**

Approval of an application for Enterprise Frontier Safeguards (EFS), an Anthropic program in beta, gives a company eligibility and does not switch EFS on. Two further actions are needed afterward: the company accepts the EFS terms, and it sets up a workspace. This applies on Claude Platform, Claude Platform on AWS and Claude Models on Google Cloud (Anthropic managed), where companies apply through the Verification Portal, Anthropic's site for applying to programs.